Suppose you shared a Claude artifact with your whole organization on a Team or Enterprise plan, but you don't want it listed where coworkers browse. Open Share and turn off Show on Explore. From then on, colleagues can find the artifact only through its link. The listing in question is Explore, a beta page on the web and in the desktop app that collects shared artifacts for coworkers, and anything shared organization-wide may show up on it.